# Design note: handling the PAR response in Sign in with Claude

This note describes how a back end should act between a pushed authorization request (PAR) and the browser redirect. PAR is the Sign in with Claude (beta) call that submits the authorization values to `https://auth.claude.com/v1/oauth/par` ahead of the redirect.

**Request shape by client type.** A client that authenticates with a client assertion, a short-lived JWT from its identity provider, puts `client_assertion_type` and `client_assertion` in the JSON body. A public client omits both fields.

**Success path.** The server answers 201. The JSON has a `request_uri`, for example `urn:ietf:params:oauth:request_uri:EXAMPLE`, and `expires_in` with the value 600. The reference is therefore good for 600 seconds. The push happens on each click, and the click is then answered with a 302 to `https://auth.claude.com/oauth/authorize`. The query string holds `client_id` and `request_uri` and nothing more.

**Error path.** If the push returns an error, the browser is not redirected. The order of operations enforces this: the status check comes before the body is read, and the URL is built last. In this Python code, `response` is the `httpx` response to the push and `CLIENT_ID` is the app's client ID.

```python
from urllib.parse import urlencode

AUTH = "https://auth.claude.com"

response.raise_for_status()  # on an error, do not redirect the browser
request_uri = response.json()["request_uri"]  # valid for 600 seconds

query = urlencode({"client_id": CLIENT_ID, "request_uri": request_uri})
redirect_to = f"{AUTH}/oauth/authorize?{query}"  # send as a 302
```